**What a recorded summarization eval showed**

In "Summarization with Claude", a Claude Cookbook guide published on August 7, 2024, three prompts for summarizing legal documents were compared with Promptfoo, an open source toolkit for evaluating LLMs. The prompts are defined in `prompts.py` and are named `basic_summarize`, `guided_legal_summary` and `summarize_long_document`. The recorded run tested each prompt on two older models, Claude 3.5 Sonnet and Claude 3 Haiku.

The guide named Claude 3.5 Sonnet the best performer. It reached a 66% pass rate across all evals and failed 3 tests out of 45. The grading rule was strict: a single failed test was enough for the prompt to count as a fail.

Numeric scores gave a second view, and both models ranked the prompts in the same order:

| Prompt | Claude 3.5 Sonnet mean | Claude 3 Haiku mean |
|---|---|---|
| `summarize_long_document` | about 1.48 | about 1.52 |
| `guided_legal_summary` | 1.33 | about 1.44 |
| `basic_summarize` | about 1.09 | about 1.42 |

Mean score and pass rate are separate measures. Claude 3 Haiku had the higher mean on each of the three prompts, while the best-performer verdict for Claude 3.5 Sonnet was stated in terms of pass rate and failed tests.

These figures come from entirely notional data. Each document was either generated by Claude or taken from the SEC government website. The guide expects better results on real data, because a team working with its own documents knows more about the specific problem set it has to handle.